Lena has a bug that only shows up against the test database on her laptop. She has been copying query results by hand and pasting them to Claude, because Claude's cloud work can't reach that database.

Projects in Claude Code, in public beta on Pro, Max, Ultra, Team, and Enterprise plans, have a better route. Each task in a project runs as a thread, normally in the cloud. When a task needs something only your computer has, such as a local database, a device emulator, or an API behind your VPN, you can ask Claude to run that thread on your computer. Claude starts it as a Remote Control session, and the thread becomes a Claude Code session in a folder on that machine.

Lena connects the folder through Remote Control (Claude Code v2.1.302 or later), then says in the project conversation that the task should run on her computer.